**Q: If I request a model for a subagent in the TypeScript Agent SDK, that's the one it runs on, isn't it? I've been logging the requested value.**

Not always. The model a subagent starts on can differ from the requested `model` input when `availableModels` or another override applies. Log `resolvedModel` from the `Agent` tool's `AgentOutput` result instead.

Its meaning depends on `status`. On a `"completed"` result, `resolvedModel` names the model the subagent started on, and the field requires Claude Code v2.1.174 or later. On an `"async_launched"` result, returned for background tasks, it names the model in use when the task moved to the background; that behavior requires Claude Code v2.1.212 or later. The field is optional on both variants.